A museum's collections team finished repointing its catalog connection for Claude Enterprise, and then an Owner noticed the install's certificate authority marked as revoked under **Certificates** on the correct MCP tunnel's page. The engineer would like to leave it for next sprint.

It shouldn't wait. When the setup component issues the tunnel's server certificate and the install's CA fingerprint is revoked on the correct tunnel, replace the CA that setup created now. Record the old fingerprint too. The later cleanup of unused credentials uses it in steps 2 and 3: comparing CA fingerprints, and revoking credentials on the wrong tunnel. Those two steps apply only if another tunnel is involved.

An Owner or Primary Owner makes the check in claude.ai, from **Organization settings > Tunnels**. For a research preview tunnel, this procedure applies only on release 3.0.0 or later.